The performance-report skill in Anthropic's marketing plugin names five things to look for when identifying trends in performance data. Directional trends are a metric going consistently up, down or flat over 4+ periods. Inflection points mark where performance changed direction, prompting the question of what happened then. Seasonality means predictable patterns by day of week, month or quarter. Anomalies are one-time spikes or drops, examined for their cause and whether they are repeatable. Leading indicators are the metrics that change first and predict future outcomes.